Effort defaults and supported effort ranges vary by Claude model, so a step down to a lower tier needs a fresh configuration. Confirm first which parameters and effort levels the target tier supports, including the `thinking` configuration that the current code sends, because the target may reject it. Then reset effort to that tier's own default, not to a hardcoded level, and re-sweep downward from there. A tier without `effort` support offers nothing to sweep and is evaluated at its single default only.